The MCP Registry is the official, centralized repository of metadata for publicly accessible Model Context Protocol (MCP) servers. Major trusted contributors to the MCP ecosystem back it, among them Anthropic, GitHub, PulseMCP, and Microsoft. The registry is currently in preview, which means breaking changes or data resets may occur before it reaches general availability. Anyone who runs into a problem can report it on GitHub at https://github.com/modelcontextprotocol/registry/issues.